For a week, an engineer on an event-planning assistant has moved `cache_control` markers between blocks, and the Claude API cache hit rate has not changed.

Prompt caching is a prefix match over the prompt rendered as `tools`, then `system`, then `messages`; any change invalidates everything after it. Three architectural decisions matter more than marker placement and should be fixed first:

1. Keep the system prompt frozen. Dates, modes and user names belong later, in `messages`.
2. Don't change tools or model mid-conversation. Tools render at position 0, and caches are model-scoped.
3. Make fork operations reuse the parent's exact prefix. A fork is a separate API call for side work such as summarization, compaction or a sub-agent; it copies the parent's `system`, `tools` and `model` verbatim and appends its own content at the end.

The engineer returns to marker positions once these hold.